**Worked example: matching an invoicing job to Jaz Accounting tools**

Suppose a finance team wants to bill a new customer using Jaz Accounting, a plugin in the Claude marketplace. The plugin's listing calls it IFRS-first (IFRS being the International Financial Reporting Standards), and says it is multi-currency and multi-user by default. The walk-through below pairs each stage of the job with tools by their names. It is an illustration, not a required order.

1. **See what is available.** A team member asks the agent "what can you do?" The listing recommends this question for obtaining the full map of the plugin's operations.
2. **Look for the customer.** `search_contacts` and `list_contacts` are the contact tools named for finding records, and `get_contact` is the one named for fetching a single contact. The same group includes `get_contact_signals`.
3. **Add or correct the customer record.** The matching names are `create_contact` for a new entry and `update_contact` for a change.
4. **Prepare the invoice.** `create_invoice` fits the first step, `update_invoice` fits a correction, and `delete_invoice` fits an invoice raised by mistake.
5. **Complete it.** `finalize_invoice` and `download_invoice_pdf` correspond to finalizing the invoice and getting a PDF copy.
6. **Handle credits and payment.** The relevant tools are `apply_credits_to_invoice` and `pay_invoice`.
7. **Review afterwards.** `list_invoices`, `search_invoices` and `get_invoice` are the names for looking invoices up again. If the team also wants to view bills, the plugin has `list_bills`.